**If a Claude API response gets clipped by `max_tokens` during an eval, it's basically a failed call, so it belongs in the error log, right?**

No. The error sidecar, `errors.jsonl`, is only for attempts that never produced scorable output, and a clipped response did produce output. Have your runner write it to `results.jsonl` as a normal result row, record its `stop_reason`, and mark it `status: truncated`.

That flag controls how the row is treated in reporting. The truncated answer is counted and shown, so anyone reading the results can see how many responses hit the limit, but it is not averaged in as a wrong answer. A cutoff reflects the token limit you configured, so scoring it as incorrect would blame the model for your harness settings.